A startup crash with `0xC0000005` and no Windows crash record is what `bash.exe` or `sh.exe` from Git Bash produces when the Anthropic Sandbox Runtime (srt) runs it with `windows.backend: 'mxc'`. The same happens to the Unix tools in Git for Windows' `usr\bin` and to git hooks or aliases run through `sh`, while native `git.exe` is unaffected. The shell for this experimental backend should be cmd or PowerShell. What the crashing programs share is the MSYS2 runtime, `msys-2.0.dll`, whose programs crash inside an MXC BaseContainer.